A server author keeps patching around a gap in the Model Context Protocol (MCP) and wants a group to back a real fix. He needs a working group to sponsor a Specification Enhancement Proposal (SEP), MCP's design document for a feature or process.

1. Check whether the idea fits the current focus on the MCP roadmap.
2. Bring it to the working group that covers the area, in its Discord channel or at a meeting.
3. Reach consensus in that group, then draft a SEP that the group wants to sponsor. Read the design principles, try the idea as an extension first where its shape allows, and build a prototype that meets the Prototype Requirements.
4. The working group brings the SEP to the Core Maintainers for review.

The drafting comes after consensus, so his first conversation happens before any document exists.